# Four misconceptions about `search_result` blocks in the Claude API

A `search_result` block passes your own retrieved content to Claude so that the answer can cite it by the `source` and `title` you supplied. The feature is stable and works on supported models such as `claude-opus-5-6`. These four beliefs about it are wrong.

**"One search result holds one piece of text."** The `content` field is an array. A single result can list several `{"type": "text", "text": "..."}` entries under one `source` and `title`, so a guide's passages on authentication, rate limits and error handling can each be a separate block.

**"Claude will quote only the relevant sentence from a long block."** The text block is the smallest unit that can be cited. If a whole article is packed into one block, each citation of that result carries the entire article in `cited_text`.

**"Search results have their own citation logic, unlike anything else on the platform."** Custom content documents in the Citations feature follow the same model. In both, the developer's division of the text into blocks fixes where citations begin and end, and a citation points to blocks by index.

**"Results from a tool need a different format than results in a user message."** The block looks identical in both positions: `type`, `source`, `title`, `content` and `citations`. What must also match is the citation setting. Citations are disabled by default, and a request in which some results enable them while others do not returns an error. When a Messages API request combines both kinds, set `"citations": {"enabled": true}` on all of them or leave citations disabled on all of them. Managed Agents accepts `search_result` blocks only in tool results.